Working from notes a colleague left, a sales operations analyst calls a Zoom tool by the name written there. The reply is code `-32602` with the message `Can not found tool: ... in this MCP Server`.

The partner-built Zoom plugin's MCP error reference gives two causes: the tool name is wrong, or the call went to the wrong MCP server surface. The second is possible because the Zoom MCP server, the Zoom Docs MCP server and the Whiteboard MCP server are separate surfaces with separate endpoints.

The fix is to re-run `tools/list`, the request that discovers the current MCP tool list, and to use the current live tool names for that endpoint. The analyst runs it against the endpoint he is calling and compares the result with the notes, replacing any name that doesn't appear.